Waiting for Claude to copy out long passages is wasted time when all a search pipeline needs is a new ordering. That delay appears if a re-ranking prompt, one that has Claude reorder retrieved chunks, asks for the full text of every relevant document. Claude Academy's Vertex AI course avoids it by labeling every chunk uniquely in advance, so Claude's answer can be just the labels in ranked order. The ordering survives and the step finishes much sooner. These labels are the document IDs.